# Code Review: Summarizing `science_metrics` from the Claude Enterprise Admin API

The Python function under review takes a `science_metrics` object, already parsed from JSON. That object holds per-member Claude Science metrics and comes from `GET /v1/organizations/analytics/users` in the Claude Enterprise Admin API.

```python
def summarize(science_metrics):
    sessions = science_metrics["distinct_session_count"]
    return {
        "messages_per_session": science_metrics["message_count"] / sessions,
        "skills": science_metrics["skills_used_count"],
    }
```

**1. Handle null.** `distinct_session_count` is the number of distinct Claude Science sessions, and it is null on aggregated rows where a distinct count can't be computed. Dividing by `None` raises an error, and substituting zero would misreport the row.

**2. Drop the ratio.** `message_count` is the number of messages sent in Claude Science sessions, but message counts cover only the standalone Claude Science app. Use of the Claude Science plugin in Claude adds to session and skill counts, so the ratio mixes two scopes.

**3. Rename `skills`.** `skills_used_count` is the total number of skill invocations, so the label should say invocations.

**4. Include the remaining fields.** `delegation_count` counts handoffs to a specialized agent, and `remote_compute_job_count` counts remote compute jobs launched from Claude Science sessions.

**5. State the plan requirement.** This API, which returns Claude Science usage alongside the organization's other products, is for Enterprise plans only.

```python
def summarize(science_metrics):
    """Claude Enterprise Admin API data; Enterprise plans only."""
    sessions = science_metrics["distinct_session_count"]
    return {
        "sessions": "not computed" if sessions is None else sessions,
        "messages_standalone_app": science_metrics["message_count"],
        "skill_invocations": science_metrics["skills_used_count"],
        "delegations": science_metrics["delegation_count"],
        "remote_compute_jobs": science_metrics["remote_compute_job_count"],
    }
```